Code that trims conversation history to fit a Claude model's token capacity on the Claude API can keep its threshold when the same model is called through Claude Models on Google Cloud (Anthropic managed). The reason is that the two share the same size for each model's context window. Only a change of model, not the move to the Anthropic-managed Google Cloud offering, calls for checking that limit again.